While tidying a deployment script, Ilya finds a line that he doesn't recognize in the call that sets his company's plugin installation default, and he wonders whether deleting it will break anything:

```bash
-H 'anthropic-beta: ce-plugins-2026-09-01'
```

The call goes to the Claude API's Update Plugin Marketplace endpoint, `POST /v1/organizations/plugin_marketplaces/{marketplace_id}`. That endpoint accepts the `anthropic-beta: ce-plugins-2026-09-01` header but does not require it, so Ilya may keep the line or drop it. Dropping it comes with a condition: a request without the beta header must send `anthropic-version`. If he removes the line, he makes sure the script contains a version header such as this one:

```bash
-H 'anthropic-version: 2026-10-21'
```

The endpoint is part of the Plugins API, which only Claude Enterprise organizations can use. Claude Platform (Claude Console) organizations and organizations with HIPAA readiness enabled cannot.